Managed Agents sessions cannot use batch processing, the Claude API feature that takes 50% off every token in a request and returns results asynchronously within 24 hours. A cost plan for a workload that runs in Managed Agents sessions should leave the batch discount out, even when the work is unattended and could tolerate a delay.